A newsletter-writing product compares two models through the Claude API. To save setup time, the developer has one of the two contenders grade both sets of drafts. It wins narrowly.

That result is open to self-preference. An LLM judge, meaning a model that scores outputs, tends to prefer outputs resembling its own when it comes from the same family as a model under test. Claude Platform's eval guidance therefore says to avoid using the exact model under test as its own judge.

The first change is to hand grading to a model that is not one of the contenders. Because the margin here is narrow, the developer should also consider the two options suggested for close calls: a judge from a different model family, or a small jury of several judges. The drafts can then be regraded before a winner is picked.